Saving a refreshed customer OAuth access token inside an agent's sandbox takes three steps in Python: create a `0700` directory, write JSON to a `0600` temporary file in it, and move that file to its final name, `<profile>.json`. For Linked billing in the Claude Platform OAuth beta, `write_credentials_file` performs them. Call it in the sandbox, as the agent's user.

```python
import json
import os
import tempfile
from pathlib import Path


def write_credentials_file(
    config_dir: Path, profile: str, token: str, expires_at: int
) -> None:
    """Run this in the sandbox, as the agent's user."""
    credentials_dir = config_dir / "credentials"
    credentials_dir.mkdir(mode=0o700, parents=True, exist_ok=True)
    body = {"type": "oauth_token", "access_token": token, "expires_at": expires_at}
    handle, temporary_path = tempfile.mkstemp(dir=credentials_dir)  # mode 0600
    with os.fdopen(handle, "w") as temporary_file:
        json.dump(body, temporary_file)
    os.replace(temporary_path, credentials_dir / f"{profile}.json")
```